**Choosing a client for EFS customer-owned storage setup: cURL, `ant` CLI or SDK**

Enterprise Frontier Safeguards (EFS, beta) lets you register a Google Cloud Storage bucket as customer-owned storage through the Admin API. The clients differ mainly in how many headers they leave to you. In the table, "External Storage" means Anthropic's record of your bucket.

| | cURL | `ant` CLI | SDKs |
|---|---|---|---|
| Credential | You send it | Automatic | Automatic |
| `anthropic-version` | You send `2026-10-21` | Automatic | Automatic |
| EFS beta on External Storage requests | You send it | Automatic | Automatic |
| EFS beta on workspace requests that set `inference_data_privacy` | You send it | You pass `--beta` | You pass it to the SDK |

**cURL** suits you if you want one uniform rule: `anthropic-version: 2026-10-21` and `anthropic-beta: efs-2026-10-01` go on every request, with no exceptions to remember.

**The `ant` CLI** suits shell work with fewer headers to type. Its exception is the workspace request that sets `inference_data_privacy`, where you give `efs-2026-10-01` to the `--beta` flag.

**An SDK** suits setup that lives inside application code. Python, TypeScript, C#, Go, Java, PHP, Ruby and Rust all share the CLI's exception: when a workspace request attaches or detaches storage by setting `inference_data_privacy`, supplying `efs-2026-10-01` is your job.

Rust has one additional step. Its Admin API methods have to be turned on with a feature:

```bash
cargo add anthropic --features admin
```